**Worked example: one question for web search, one for your own function**

Suppose a Python application built on the Claude API must answer "What is the latest on the Mars rover?" The web search tool fits, and it is a server tool, so the code runs on Anthropic's side. Enabling it takes a `type` and a `name`:

```python
client = anthropic.Anthropic()
response = client.messages.create(
    model="claude-opus-5-6",
    max_tokens=4096,
    tools=[{"type": "web_search_20260209", "name": "web_search"}],
    messages=[{"role": "user", "content": "What is the latest on the Mars rover?"}],
)
print(response.content)
```

The search happens on Anthropic's infrastructure, and the cited results are in this same response. The application performs no search itself.

Next, the application needs Claude to use its own weather lookup. That is a client tool, which executes in the application, and its entry in `tools` has a different shape. You supply a `name`, a `description`, and an `input_schema` that spells out the arguments:

```json
{
  "name": "get_weather",
  "description": "Get the current weather for a given location.",
  "input_schema": {
    "type": "object",
    "properties": {
      "location": {
        "type": "string",
        "description": "City and state, e.g. San Francisco, CA"
      }
    },
    "required": ["location"]
  }
}
```

A call to this tool takes two requests. The first response contains a `tool_use` block. After running the lookup, the application appends `{"role": "assistant", "content": response.content}` and then a user message holding a `tool_result` block, with `tool_use_id` set to the call's `id` and `content` set to the weather. It calls `client.messages.create` again with the same `tools`, and Claude's answer arrives in a `text` block.